**Q: I put a `!` in my PR title and added a `BREAKING CHANGE:` note for terraform-provider-anthropic. I assumed that declaring the break would downgrade the review finding. Does it?**

It doesn't. Under the Anthropic Terraform provider's REVIEW.md, neither a `!` in the title nor a `BREAKING CHANGE:` note lowers the severity. The stated reason is that a declared break costs Terraform users just as much as an undeclared one. Your pull request therefore gets the same blocking finding (Important, fix before merge), with the compatible alternative spelled out. The break can still ship, but doing so is the maintainers' call. In the file's words, review "makes sure it is never the easy path".